**Operations runbook: what to maintain after GitHub Actions is connected to Claude**

This runbook is for whoever inherits a Workload Identity Federation (WIF) setup, in which GitHub Actions runs exchange GitHub identity tokens for short-lived Claude API access tokens.

**Inventory.** The configuration lives in two places. On GitHub, the workflow grants `id-token: write` and writes its OIDC token to a file. On Anthropic's side, there is a registered federation issuer, a service account and a federation rule.

**When GitHub rotates its signing keys.** Anthropic refreshes the keys automatically, provided the issuer is in discovery mode. That mode suits GitHub because its OIDC discovery document and JWKS are published publicly. Confirm that the registration reads:

```json
{
  "name": "github-actions",
  "issuer_url": "https://token.actions.githubusercontent.com",
  "jwks": { "type": "discovery" }
}
```

**When checking what the rule grants.** Compare it with the example rule `gha-main`:

| Field | Example value |
|---|---|
| `issuer_id` | `fdis_...` |
| `target` | `{"type": "service_account", "service_account_id": "svac_..."}` |
| `workspace_id` | `wrkspc_...` |
| `oauth_scope` | `workspace:developer` |
| `token_lifetime_seconds` | `600` |

**When someone asks to widen access.** Start from the principle that a rule should trust only the intended workflow runs and stay as specific as the workload permits. A value such as `repo:your-org/your-repo:ref:refs/heads/main` for `subject_prefix`, the field matched against the token's `sub` claim, is the model to follow. Approve `repo:your-org/your-repo:*` only if a single rule has to match multiple event types from that repository. Any such approval should also require a `claims.ref` constraint in the rule's `match` object.